**Can I write a test asserting that every report from Claude reaches the user before it waits?**

*We have a user-messaging tool and use the recommended text when answering `wait` calls.*

Nothing guarantees that outcome, so the assertion can fail. With async tools on the Claude Messages API, `wait` is the tool that Claude calls when it has nothing else to do or say until a result arrives. A tool that sends the user a message and the recommended text for wait answers both make it more likely that your application gets Claude's reply or report. Claude can still write text and then call `wait`, and on some models that text arrives as an empty `thinking` block at the default `thinking.display`. The recommended text also helps less on Claude Fable 5 than on the other models.